"Create Claude profile" is the menu option that sets up a Claude profile and username, both in beta on Ultra plans. Sign in at claude.ai to the account that should keep the username, click your initials or name in the lower left corner, and select the option. Check that the email shown is the account you want, then enter your choice under Username. A name, bio, and links are optional, as is turning on Public profile if your account can have one. Read the terms and agree to them to continue. The username can't be changed or transferred later.